**A queue forming at the airport kiosk**

Travelers at an airport help kiosk watch Claude's directions appear on screen while people wait behind them. The developer chose the model by answer quality alone and never asked how quickly it had to respond.

Speed is one of three criteria to weigh when choosing a Claude model. The other two are capabilities, meaning the features the application needs, and cost, meaning the budget for both development and production usage. For a kiosk, speed has to be settled up front with the others.

Fast mode is the Claude Platform option aimed at this criterion. It delivers up to 2.5x higher output speed. Two conditions apply: it comes at premium pricing, and it is available only on supported models. The developer therefore checks that the kiosk's model supports fast mode, then weighs the premium against the production budget.